**Viewing your own keys versus managing keys from code**

A developer who wants to see or create their own Claude API keys goes to the API keys page in the Claude Console. Managing keys programmatically is a different job: a program fetches information about a key in the organization by supplying that key's ID and authenticating with an Admin API key. For that programmatic lookup, the fitting tool is the Admin API endpoint Retrieve API Key.